**How Claude reaches websites in Cowork**

*New admin here. Can Claude browse the web during a Cowork task, and do we have to roll out a Chrome extension for that?*

Claude can open websites in Cowork in two ways, and only one of them needs the extension. The first is a browser built into the Claude desktop app. The second is members' own Chrome, through Claude in Chrome, which requires members to have the extension installed.

On Team and Enterprise plans where Chat and Cowork are separate options, owners can enable one, both, or neither. You could leave the built-in browser on and skip Claude in Chrome, or turn off both. The controls are in **Organization settings > Capabilities**.